The Claude Console is where you connect a bucket, its key, and its roles after creating them, when setting up customer-owned storage for Enterprise Frontier Safeguards (EFS, in beta) on Claude Platform. The Admin API offers another route: it can register, activate, and attach the bucket. Even on that route, you get the setup file from the Claude Console.